`gt`, `gte`, `lt` and `lte` are the range bounds that Get chat messages accepts in the Claude Compliance API for Claude Enterprise organizations. Each attaches to `created_at` or `updated_at`, giving parameters such as `created_at.gte` or `updated_at.lt`. The returned `chat_messages` array is sorted by `created_at`, and `order` sets the direction to `asc` or `desc`.

```bash
curl --fail-with-body -sS -G \
  "https://api.anthropic.com/v1/compliance/apps/chats/claude_chat_01H5CWunD7RpVJ5bHa8RCkja/messages" \
  -H "x-api-key: $ANTHROPIC_COMPLIANCE_ACCESS_KEY" \
  -H "anthropic-version: 2026-10-21" \
  --data-urlencode "updated_at.gte=2026-04-10T00:00:00Z" \
  --data-urlencode "order=asc"
```